Counting containers is the first thing a theater's ticketing developer does with any trial setup, because she wants to know which pieces are plumbing and which are only a demo. She is testing a way for Claude to reach a seat-map server that has no public port.

In the quickstart for MCP tunnels on Claude Platform (research preview), `docker-compose.yaml` defines three services:

- `mcp-proxy` is the proxy, which terminates inner TLS and holds the routes to MCP servers.
- `cloudflared` runs with the tunnel token and points at the proxy.
- `hello-mcp` is a sample MCP server with a single greeting tool.

The first two make up the two-container tunnel stack, and `hello-mcp` runs alongside it as the server for Claude to call. Each of the three service definitions carries the same restart policy:

```yaml
restart: unless-stopped
```